Say an administrator disables the organization's key in Google Cloud KMS at 2:00 p.m., and that key protects certain data Claude stores. By roughly 3:00 p.m., Anthropic is no longer able to decrypt that data, because the cutoff arrives within about an hour of disabling. This is how disabling behaves for customer-managed encryption keys (CMEK), the feature that puts the key for certain data at rest in the customer's hands.